**Text that Claude Code could execute on load**

Claude Code can run a `!`-marked shell command at the moment it loads a skill's or command's text. For that reason the Plugins API, used by Claude Enterprise organizations (not Claude Console or HIPAA-readiness ones), looks for such commands, and for text that would become one after an argument or plugin option is inserted. The check can extend to other Markdown, such as any `SKILL.md`, and to all Markdown files when the server cannot determine what Claude Code would load. A match sets `reach` to `privileged` unless the version is `remote`.